To let only certain Claude Enterprise members use an internal MCP server, put the access restriction on the server itself. Two properties of the connection make this necessary. First, a route (the proxy's forwarding path to a server) can be called for any member of the organization. Second, no authentication to the server comes from the MCP tunnel, the feature that brings requests from Anthropic into the network.